**Q: Why do I see both journal-entry and journal-entry-prep in the Finance plugin for Claude? What does each one cover?**

They are two separate skills whose descriptions overlap, and both prepare journal entries with proper debits and credits. The `journal-entry` skill includes supporting detail and is used when booking month-end accruals (AP, meaning accounts payable, along with payroll and prepaid), recording depreciation or amortization, and posting revenue recognition. The `journal-entry-prep` skill prepares entries with supporting documentation for month-end close. Its uses include accruals, prepaid amortization, fixed asset depreciation and payroll entries. Entries from either Finance plugin skill should be reviewed by qualified financial professionals before use in reporting or filings.